Priya, a backend developer, has read the demo that runs each agent session in a Cloudflare container. She wants to know whether the same flow can work with no container at all.

It can. The Cloudflare Worker variant of the self-hosted sandbox demos in anthropics/claude-quickstarts, at `managed-agents/self-hosted-sandboxes/cloudflare-worker/`, keeps the shape of the `cloudflare-containers` variant: a webhook arrives, the queue of work is drained, and each session gets its own runner. The difference is that there is no container. The runner is a Cloudflare Durable Object, defined in `src/runner.ts`, which runs the TypeScript SDK's `client.beta.sessions.events.toolRunner()`. The agent's tools act on a fake filesystem kept inside the isolate and defined in `src/tools.ts`. The queue comes from the self-hosted environment (`config: {type: self_hosted}`), which serves as a work queue rather than a sandbox template.